Infinite value is what results when a discounted cash flow model sets terminal growth above the weighted average cost of capital (WACC), according to the dcf-model skill in Anthropic's anthropics/financial-services repository. Growth assumptions can also fail when projected rates depart from what the company achieved historically, when industry limits on growth are ignored, when revenue growth does not match unit economics, or when margins expand without an operational reason. The dcf-model skill groups all five of these under the heading "Growth Assumption Flaws."